**`runner did not register within ETA after max attempts`**

`runner did not register within ETA after max attempts` is the spawn error shown in the **Activity** tab of a Claude Code self-hosted environment when the `spawn-runner` hook, which starts on-demand runners, finds the workload already present and exits 0 without creating anything. The affected re-opened session, one whose user sent a message after its runner exited, moves from **Queued** to **Failed** after 10 such requests in a row. Self-hosted environments are in public beta on Team and Enterprise plans.